**Freeing a message thread after an early exit from a stream**

Suppose a user cancels a reply halfway while your app streams through the SDK helper for message threads (Claude API beta for sending only new messages each turn). The thread needs to be free before the next turn, so end the stream. Java, Ruby and PHP do this with `close()`, and Go with `Close`. TypeScript accepts either `abort()` or exiting the loop. Exiting the `with` block is enough in Python, and in C# exiting `await foreach` disposes of the enumerator. Normally, consume the entire stream, because the helper records the response upon reaching `message_stop`.